**Q: CHAT and TIMELINE files in a Zoom cloud recording: what's in them, and in what format?**

According to the file types reference in the Recording & Transcription guide of the partner-built Zoom plugin for Claude (anthropics/knowledge-work-plugins), the CHAT file type holds chat messages and has the .txt extension. The TIMELINE file type holds meeting timeline events and has the .json extension. TIMELINE shares .json with the TRANSCRIPT file type, which is the transcript with timestamps, so go by the file type when you need one and not the other. CHAT and TIMELINE are two of the six types the guide lists, alongside MP4, M4A, TRANSCRIPT and VTT.